After an hour of hand-typed `openssl` commands, Tomás still lacks working certificates for the VM his Claude Code runners will connect through. Claude Code's self-hosted Agent Proxy (public beta) has a CA script for this. With the `agent-proxy` account already created, he saves the script as a file, sets `PROXY_SAN` to the address runners connect to (`DNS:<host>` or `IP:<address>`), and runs the file as root with `bash`.

```bash
#!/bin/bash
set -euo pipefail
umask 077
PROXY_SAN='DNS:<proxy-host>'
DEST=/etc/agent-proxy
OWNER=agent-proxy
WORK=$(mktemp -d)
trap 'status=$?; rm -rf "$WORK"; [ "$status" = 0 ] && echo OK || echo FAIL' EXIT
case $PROXY_SAN in *'<'*) echo 'Set PROXY_SAN first' >&2; exit 1 ;; esac
if [ -e "$DEST/interception-ca.pem" ] || [ -e "$DEST/tls.crt" ]; then
  echo "$DEST already holds certificates" >&2; exit 1
fi
case $DEST in /*) ;; *) echo 'Set DEST to a full path' >&2; exit 1 ;; esac
GROUP=$(id -gn "$OWNER")
[ -d "$DEST" ] || install -d -m 755 "$DEST"
if [ ! -O "$DEST" ] || [ -n "$(find "$DEST" -prune \( -perm -020 -o -perm -002 \))" ]; then
  echo "Another account owns or can write $DEST" >&2; exit 1
fi
[ -w "$DEST" ]
cd "$WORK"

printf '%s\n' '[req]' 'distinguished_name=dn' '[dn]' '[ca]' 'basicConstraints=critical,CA:TRUE' \
  'keyUsage=critical,keyCertSign,cRLSign' 'subjectKeyIdentifier=hash' > ca-conf
for ca in interception-ca serving-ca; do
  openssl req -x509 -config ca-conf -extensions ca -newkey rsa:3072 -nodes -days 1825 \
    -subj "/CN=Agent proxy $ca $(date -u +%Y%m%d%H%M%S)" -keyout "${ca}-key" -out "${ca}.crt"
done
cat interception-ca-key interception-ca.crt > interception-ca.pem

openssl req -new -config ca-conf -newkey rsa:2048 -nodes -subj "/CN=agent proxy" \
  -keyout tls.key -out tls-request
printf '%s\n' "subjectAltName=$PROXY_SAN" 'extendedKeyUsage=serverAuth' \
  'authorityKeyIdentifier=keyid' > tls-ext
openssl x509 -req -in tls-request -CA serving-ca.crt -CAkey serving-ca-key \
  -set_serial "0x$(openssl rand -hex 16)" -days 1825 -extfile tls-ext -out tls.crt
openssl verify -CAfile serving-ca.crt -purpose sslserver tls.crt
if grep -l 'PRIVATE KEY' ./*.crt; then exit 1; fi

install -m 644 interception-ca.crt serving-ca.crt "$DEST"
install -m 600 -o "$OWNER" -g "$GROUP" tls.key interception-ca.pem "$DEST"
install -m 644 tls.crt "$DEST"
```

It makes two certificate authorities (the interception CA and the serving CA) and the listener certificate, each valid for five years (1825 days). A final `OK` means the certificate verifies and the files are in place.